**Image tiers: four limits and one silent failure**

The high-resolution tier of the Claude API covers Claude 4.7 and later models. It processes an image without resizing up to 2576 px on the long edge and 4784 visual tokens, the unit of image cost. The standard tier covers every other Claude model and sets both numbers at 1568.

| Tier | Max long edge | Max visual tokens |
|---|---|---|
| High-resolution | 2576 px | 4784 |
| Standard | 1568 px | 1568 |

Coordinate conversion must use the limits of the model that was called. The wrong tier's limits silently shift every converted coordinate.